Four engineers maintain the agents behind a logistics company's dispatch tool. Prompt changes happen through one-off scripts on laptops, with no review and no history, and the agent IDs live in a shared note.

For Claude Managed Agents (beta), the `ant` CLI's `ant apply` command keeps agents, environments and skills as version-controlled files. The team defines each agent in a file, commits it, and syncs it:

```
ant apply
```

The agent's ID is recorded in `claude-lock.json`, and every run loads that ID and calls `sessions.create()`. To change an agent, an engineer edits its file and runs the command again. An update made outside the files makes the next `ant apply` refuse to run, so the laptop scripts have to go.

For other shell work, the CLI can also drive the API directly, with `--transform` and `@file` inlining.